**When an admin document counts as present in Claude Code**

A *present* admin document stops Claude Code from selecting the user-writable HKCU registry ranked below it. A document is present in any of these cases:

* It sets any policy key to a value other than `null`, even a value Claude Code can't read.
* It is a managed settings file or `managed-settings.d` directory that exists but can't be read.
* It is an HKLM value too large to read.
* Outside WSL, it is an HKLM value that Windows denies access to.

A policy key is any settings key besides `wslInheritsWindowsSettings` and `managedSourcesBehavior`.